**How `quote-build` uses a sourced outside-processing line**

`quote-build`, a skill in the Claude for Manufacturing plugin, receives a sourced outside-processing line from the `supplier-quote-request` skill when a quote triggered the sourcing event and a bid has been awarded. The line summarizes the awarded supplier bid, with its prices, tooling, lead time and validity. `quote-build` does two things with it. It cites the line on the internal sheet, and it puts the line's lead time into the date check. In the plugin's sample line for black oxide, that lead time reads "5 working days from receipt of parts".